# Feature-flag fetching turned off and Code Mode

Turning off feature-flag fetching, for example with `DISABLE_TELEMETRY`, can leave Claude Code without its experimental Code Mode, the feature in which Claude writes JavaScript that makes tool calls. If you want to remain on the version you have, unset whichever variable disables the fetching. If you can upgrade, update Claude Code to meet the telemetry settings requirement for Code Mode. The session describes this situation as `it needs settings that Claude Code downloads from Anthropic`.